**Auditing worker code before a move**

Before pointing existing workers at a self-hosted Claude Managed Agents server, read through the code that builds their tool results. Look for any place that hands back a picture or a document as a web address. Each of those results will be met with a `400` error, because workers on this server can't return images or documents by URL. The field to search for is a source whose type is `url`.